A screenshot in a regional newspaper's internal wiki shows a switch for automatic credentials in the dialog that links Claude agents to the archive-search MCP server. The developer repeating the setup sees a notice where the switch should be and suspects a bug.

The Claude Console is working as designed. When creating an MCP tunnel (research preview on Claude Platform), the **Set up programmatic access** toggle appears only for roles that can manage federation rules, and for those roles it starts switched off. Other roles get the notice.

She can keep going, because the remaining steps of the **Create tunnel** flow are identical. Her tunnel stack, the software deployed inside the newspaper's network, uses the manual flow: she gets the tunnel token, generates and registers a CA certificate, and supplies the token and server certificate as secrets.